**SSH or HTTPS for an `owner/repo` marketplace**

GitHub shorthand such as `your-org/plugins` doesn't state a protocol, so Claude Code picks one when it clones a private plugin marketplace written that way. The choice follows a test of your SSH key against `github.com`: a key that authenticates leads to an SSH clone, and otherwise HTTPS is used. If you want HTTPS every time, for example because your access was set up with `gh auth login`, bypass the test by setting `CLAUDE_CODE_PLUGIN_PREFER_HTTPS=1`.